# Pre-flight checklist: the mock sign-in provider for self-hosted Claude Managed Agents

The console on a self-hosted Claude Managed Agents server requires single sign-on (SSO). For an optional trial on the Docker Compose development stack, the release ships a mock sign-in provider. Work through this list in order.

**Before the restart**

- [ ] All data in the stack is throwaway. Whoever reaches the mock provider receives an administrator's token.
- [ ] You know who can reach it. On Docker Desktop, the sandbox containers that run agent tools can. Under some Docker Engine releases before 28.3.3, so can machines on your network.
- [ ] Nothing on your machine occupies port 8080.
- [ ] You are in the terminal reserved for `docker compose`, not the one used for the `ant` CLI.

**The restart**

```bash
export COMPOSE_FILE=docker-compose.yml:docker-compose.oidc.yml
docker compose up --build -d
```

- [ ] Any further terminal opened for `docker compose` gets the same `export` line, since the setting does not carry over.

**Signing in**

- [ ] The browser runs on the same machine as the stack.
- [ ] At `http://127.0.0.1:8400/`, click **Continue with SSO** and pick **alice**, who is the demo administrator.
- [ ] Choose **Sessions** in the sidebar, and then the session you want to watch.

**Changing server settings afterward**

- [ ] The edit goes into `compose.config.oidc.yaml`. In this stack, `compose.config.yaml` is the wrong file.
- [ ] The edit is followed by a restart of the server:

```bash
docker compose restart cma-server
```